An administrator who wants a starting point for configuring Claude Code across an organization can begin from sample settings files and adapt them. Responsibility for the correctness of the resulting configuration stays with the person who uses them, because the samples are, in the words of their README, "community-maintained snippets which may be unsupported or incorrect." These samples live in the `examples/settings` folder of the anthropics/claude-code repository on GitHub.